**Worked example: a daily adoption dashboard for a Claude Enterprise organization**

An administrator wants a dashboard showing how an organization used Claude on a particular day, and also wants a new group for the people running a pilot. The Claude API's beta organization endpoints supply each part.

The developer panel comes first. The administrator calls the Claude Code report, which returns daily aggregated usage metrics for Claude Code users. Analyzing developer productivity and building custom dashboards are the uses that Anthropic names for it.

```
GET /v1/organizations/usage_report/claude_code
```

Next is a panel for connectors, skills and plugins. Each of these calls covers a given day:

```
GET /v1/organizations/analytics/connectors
GET /v1/organizations/analytics/skills
GET /v1/organizations/analytics/plugins
```

The connector call yields usage for each connector, and the skill call yields usage for each skill. Both use cursor-based pagination, so the dashboard reads them page by page with a cursor. The plugin call is paginated as well and reports install and invocation usage for each plugin.

A third panel shows what was created. The artifacts call returns that day's artifact-creation activity, divided by MIME type, the identifier of a content format.

```
GET /v1/organizations/analytics/artifacts
```

Last, the administrator creates the pilot's RBAC (role-based access control) Group in the Claude Enterprise tenant.

```
POST /v1/organizations/rbac_groups
```

Because the group was created via the API, its source type is `"direct"`.